**Describing how a custom tool behaves**

A developer defining a custom tool with the Python Agent SDK may want to tell clients something about its behavior, such as that it only reads data or that it reaches external entities. Those hints travel in a `ToolAnnotations` object, supplied through the `annotations` parameter of `@tool`. None of the fields is required. The values are hints only, and a client should not base a security decision on them.

```python
from claude_agent_sdk import ToolAnnotations

hints = ToolAnnotations(readOnlyHint=True, openWorldHint=True)
# passed as @tool(..., annotations=hints)
```